# Claude Code login prompt: questions and answers

**My company uses Amazon Bedrock. What do I do before starting Claude Code?**
Set the required environment variables first, then run `claude`. The same order applies to Google Cloud's Agent Platform and Microsoft Foundry.

**Is there a guided alternative for cloud providers?**
For Bedrock and Agent Platform there is. Choosing **3rd-party platform** at the login prompt launches an interactive setup wizard for those two.

**Claude Code is waiting for a browser login, but no browser opened. How do I continue?**
Press `c` to copy the login URL to your clipboard, and paste the URL into your browser.

**I signed in, and the browser displays a code instead of returning me to Claude Code. Where does it go?**
It goes into the terminal, at the prompt that reads `Paste code here if prompted`.

**I signed in earlier. Why does first-launch setup still show the login prompt?**
One possible reason is expiry. If the earlier sign-in has expired and Claude Code can't refresh it, the prompt is shown instead of skipped, and logging in again there resolves it. The `forceLoginOrgUUID` and `forceLoginMethod` settings, which restrict the organization and the kind of login, can also bring up the prompt.

**Could my Claude Code version be responsible?**
Yes. Versions before v2.1.290 showed the prompt during setup to signed-in and signed-out users alike. Update Claude Code so that an earlier sign-in can skip it.